Feedback that took months to arrive, because of slow enterprise sales cycles, was the drawback of an enterprise coding agent that had topped software engineering (SWE) benchmarks, as Anthropic's case study recounts. In January its maker turned toward consumers, wrapping the agent in a web platform that let anyone begin building right away. The maker was Emergent, and the enterprise agent had been its second product.